**Both auto-generated tunnel certs last 90 days, correct?**

*Setting calendar reminders. I remember 90 days from somewhere, so I put that down for the CA and for the server cert.*

The 90-day figure is right for only one of them. For MCP tunnels, a research preview feature on Claude Platform, the setup component creates two certificates with different lifetimes and key types:

- **Server certificate:** RSA 4096-bit, valid for 90 days, with a wildcard Subject Alternative Name (SAN).
- **CA certificate:** ECDSA P-256, valid for 5 years.

Keep the 90-day reminder for the server certificate, which the tunnel proxy presents, and change the CA reminder to 5 years. These values describe what the setup component generates. Certificates issued from your own PKI carry whatever validity and compliant key type you gave them.